# Credentials and Signing in the Zoom Plugin's macOS Meeting SDK Reference

The Zoom plugin is a Claude plugin for planning, building and debugging Zoom integrations. It lives under `partner-built/zoom-plugin` in Anthropic's knowledge-work-plugins repository on GitHub. Among its files is a reference for the environment variables used with the macOS Meeting SDK, at `skills/meeting-sdk/macos/references/environment-variables.md`. That reference names six variables: `ZOOM_SDK_KEY`, `ZOOM_SDK_SECRET`, `ZOOM_MEETING_NUMBER`, `ZOOM_MEETING_PASSWORD`, `ZOOM_ROLE` and `ZOOM_ZAK`.

Three of the six are marked as required without any condition, and all three relate to signing. `ZOOM_SDK_KEY` is the SDK signing identity. `ZOOM_SDK_SECRET` is its counterpart, described as the server-side signing secret. A developer finds both in the same place: Zoom Marketplace -> Meeting SDK app -> App Credentials.

The third, `ZOOM_ROLE`, is the signature role. It takes `0` for an attendee and `1` for a host. Unlike the key and the secret, the role is not looked up in Zoom Marketplace. The reference gives its origin as the app's business logic, so the application itself decides which of the two values applies.

Two notes close the reference. The first reads "Keep signing on backend," which matches the description of `ZOOM_SDK_SECRET` as a server-side secret. The second concerns shipping the application: "For desktop distribution, keep runtime token handling outside checked-in configs."